Adjudicate is the second stage of the fraud-detection skill in Anthropic's Claude for Healthcare plugin. In it, Claude serves as a per-finding judge on four gray-area detectors: D2 unbundling, D4 medical-necessity, D7 outlier and D13 global-period. The stage is designed for judgment calls that a rule engine cannot make. Examples are whether a modifier-59 pair was clinically distinct, whether a utilization outlier is explainable by case mix, and whether a secondary diagnosis satisfies the LCD (local coverage determination).